**"Outbound" and "inbound" are Anthropic's words for its own traffic**

The labels outbound and inbound on Anthropic's IP address lists describe traffic as Anthropic sees it. Outbound addresses are where Anthropic's requests leave from, so your network receives them as incoming traffic, for example a tool call to your MCP server. Inbound addresses are where Anthropic receives connections, which makes them the destinations of your network's outgoing traffic to the Claude API, Claude Console and claude.ai.